# Worked example: reading a tool search response from the Claude API

A request to `claude-opus-5-6` includes the regex tool search tool and a `get_weather` tool marked `defer_loading: true`, which keeps it out of context until a search finds it. Tool search works on Claude 4.5 and later models. The user asks about San Francisco's weather, and the assistant turn looks like this, with its text blocks omitted:

```json
{
  "role": "assistant",
  "content": [
    {
      "type": "server_tool_use",
      "id": "srvtoolu_01ABC123",
      "name": "tool_search_tool_regex",
      "input": { "pattern": "weather", "limit": 10 }
    },
    {
      "type": "tool_search_tool_result",
      "tool_use_id": "srvtoolu_01ABC123",
      "content": {
        "type": "tool_search_tool_search_result",
        "tool_references": [{ "type": "tool_reference", "tool_name": "get_weather" }]
      }
    },
    {
      "type": "tool_use",
      "id": "toolu_01XYZ789",
      "name": "get_weather",
      "input": { "location": "San Francisco", "unit": "fahrenheit" }
    }
  ],
  "stop_reason": "tool_use"
}
```

**First block.** `server_tool_use` records Claude's call to the search tool. Anthropic's servers execute it, so you never answer `srvtoolu_01ABC123` with a `tool_result`. The search sits in `pattern` because this is the regex variant. Under the BM25 variant, `tool_search_tool_bm25_20251119`, the field would be `query`, holding natural language of at most 500 characters. The optional `limit` caps the number of matches at 10 here. It accepts integers from 1 to 10,000 and defaults to 5.

**Second block.** `tool_search_tool_result` repeats the search ID in `tool_use_id`. Its `content` is a nested `tool_search_tool_search_result` object, which lists discovered tools in `tool_references`. Leave this block unmodified in your message history.

**Third block.** `tool_use` is an ordinary tool call, and it is the one block that asks for work from you. Run `get_weather` with the given input and return a `tool_result` for `toolu_01XYZ789`, as in standard tool use.